Kofi leads product at a farm-equipment marketplace. His team accepts the findings from its dealer survey, yet the planning meeting keeps stalling on what to do about them.

Two parts of the synthesis written by the synthesize-research skill bridge that gap. The skill sits in the product-management plugin of Anthropic's anthropics/knowledge-work-plugins repository. Opportunity Areas are drawn from the findings and cover which user needs are unmet or underserved, where current solutions fall short, and what new capabilities would unlock value. They are prioritized by potential impact. Recommendations are meant to be specific and actionable: they say what to build, change or investigate further, and they are tied back to specific findings.

The two lists are ranked differently. Opportunities are ordered by potential impact alone, while recommendations are ordered by impact and feasibility.